Two colleagues at a software startup disagree. The head of sales wants a writing guide for his reps today, while the content editor would rather settle a few unclear points before anything is drafted.

Tribe AI's Brand Voice plugin for Claude Cowork has an option for each of them. After its discover-brand skill presents the discovery report, which summarizes the brand materials found across connected platforms, Claude is told to offer "Generate guidelines now". That option chains to this command, using the discovery report as input:

```
/brand-voice:generate-guidelines
```

The editor's preference matches a second option, "Resolve open questions first". Open questions are ambiguities the discovery agent could not resolve. Choosing this option means working through the high-priority questions before generating the guidelines. The difference between the two is order: one goes straight to generation, and the other deals with the high-priority questions first.